**The Gotchas section template (claude-md-improver)**

Gotchas is the CLAUDE.md section that the claude-md-improver skill, in Anthropic's claude-md-management plugin, sets aside for non-obvious patterns, quirks and warnings. Its template offers three kinds of entry as placeholders: a non-obvious thing that causes issues, an ordering dependency or prerequisite, and a common mistake to avoid.

```markdown
## Gotchas

- <non-obvious thing that causes issues>
- <ordering dependency or prerequisite>
- <common mistake to avoid>
```